**Design note: why MCP mirrored request data into headers and not the URL path**

SEP-2243, created 2026-02-04, needed a place outside the JSON-RPC body for Model Context Protocol (MCP) routing data on the Streamable HTTP transport. It chose HTTP headers such as `Mcp-Method`. The proposal is Final and preserved as a record of the accepted design. For binding requirements, the current MCP specification applies.

**The case for paths.** The proposal conceded two points. Flask, Express, Django and Rails offer path-based routing with minimal configuration, and URL paths are typically logged by default, which helps debugging.

**The case for headers.** It listed five advantages:

- Every widely used network load balancer can route on headers.
- Clients and servers can support multiple MCP versions more easily.
- The existing endpoint structure does not change.
- Characters such as `/`, `?` and `#`, which URLs would need encoded, can appear in values.
- Very long values do not hit URL length restrictions.

**The cost by framework.**

| Framework | Effort for header-based routing |
| - | - |
| Flask (Python) | Middleware or decorators to extract headers before routing |
| Django (Python) | Custom middleware |
| Express (Node.js) | Easy through `req.headers`, plus custom routing logic |
| Go (net/http) | Easy through `r.Header.Get()` |
| ASP.NET Core | Easy through the `[FromHeader]` attribute |

**The deciding reasons.** The first was backwards compatibility. Paths would have forced a major update on all existing MCP servers, potentially with two sets of endpoints to serve multiple versions, whereas headers ask for minimal changes on the client side. The second was the proposal's primary goal: load balancers, proxies and WAFs can handle requests without parsing the body. That gain holds whatever framework the server uses, so it outweighed the extra code.